Choosing a cloud provider over the direct Claude API does not rule out reusing cached prompt prefixes. Amazon Bedrock and its bedrock-runtime variant support it, as do Claude Platform on AWS and Microsoft Foundry. So does Claude Models on Google Cloud, in both its Google managed and Anthropic managed forms. On each of these, and on the Claude API, the status of prompt caching is stable.